Payroll-prep, a skill in Anthropic's Small Business plugin, warns that biweekly and semimonthly pay get mixed up constantly. It defines biweekly as every two weeks, which makes 26 runs a year, and semimonthly as the 15th and the last day of the month, which makes 24 runs. When an owner says "twice a month" but the last period ran the 1st through the 14th, the skill tells Claude to ask rather than assume.